**How do I track retirement timelines across the Claude models we run?**

*We have several Claude models in production, and Claude Sonnet 5.5 is now marked legacy. I take that to mean it's already shut off or about to be. Is there a single list I can plan against?*

The "Model deprecations" page on Claude Platform is that list. It gives the lifecycle status and retirement commitments for every Claude model: https://platform.claude.com/docs/en/about-claude/model-deprecations

Legacy doesn't mean switched off. Claude Sonnet 5.5 has the status "Active (legacy)" and is still available, with retirement not sooner than September 28, 2027. Anthropic does suggest that you consider migrating to Claude Sonnet 5.6, the current Sonnet model. For your other models, look up each one's status and commitment on "Model deprecations".